`/plugin install` is the Claude Code command for installing a plugin directly from the `claude-plugins-official` marketplace. The plugin's name goes before the `@` sign and the marketplace name follows it:

```
/plugin install {plugin-name}@claude-plugins-official
```

Typing the command is one of two routes described in the anthropics/claude-plugins-official README. The other is to browse for the plugin in `/plugin > Discover`.